Cloud credits are pushing a school-timetabling startup to relocate. Its scheduler calls the Claude API directly and depends on replies that fit an exact JSON format. The founders are weighing Microsoft, Google and Amazon, and they worry that the format guarantee is experimental on some of them.

The feature is structured outputs, which constrains a response to a JSON schema, and its status is stable on all seven listed platforms:

- Claude API
- Claude Platform on AWS
- Amazon Bedrock
- Amazon Bedrock (bedrock-runtime)
- Claude Models on Google Cloud (Anthropic managed)
- Claude Models on Google Cloud (Google managed)
- Microsoft Foundry

The feature's status therefore doesn't narrow the choice. The model version does affect behavior: Claude Mythos Preview and models numbered 5.5 or lower follow the earlier-model rules, which include a limit of 24 optional parameters per request.